Migration, in Claude Managed Agents, refers to the paths that lead to the GA (generally available) version of the product. Two kinds of starting point are covered: earlier APIs and preview shapes. In both cases the destination is the same, GA managed agents, so existing work built on either one has a route to follow.